**Q: I found a Zoom plugin for Claude in Anthropic's knowledge-work-plugins repo. Does it have anything that lists the Contact Center endpoints?**

A: Yes. The Zoom plugin is a partner-built Claude plugin, kept under `partner-built/zoom-plugin` in the `anthropics/knowledge-work-plugins` GitHub repository, for planning, building and debugging Zoom integrations. Its `rest-api` skill carries a reference file for this purpose:

```
partner-built/zoom-plugin/skills/rest-api/references/contact-center.md
```

The file describes itself as the authoritative endpoint inventory for the Zoom Contact Center API, and it mirrors the official Zoom API Hub OpenAPI document for that product area. Endpoints are grouped by tag, such as Address Books or Agent Statuses, and each row gives the HTTP method, the path, a short summary and the operation ID.